**Session tools update: two conditions**

The session-level update of `tools` in Claude Managed Agents (beta) changes the tools of one session that already exists. It comes with two conditions. The session has to be `idle` when you make the update. And the array you send replaces the whole `tools` array (`Tools` in C# and Go), so the request should list every tool entry the session still needs. This is the route for tightening an existing session, because updating the agent affects only sessions created afterward.